**Runbook: trying out a new extraction schema from the terminal**

Use these steps to test a schema against claude-opus-5-6 before writing any application code. The feature under test is Claude structured outputs, which holds Claude's reply to a JSON schema supplied in the request.

**Step 1. Clean the schema.** Give every object `additionalProperties: false`. Delete unsupported features, since they produce a 400 error. Drop keywords that JSON Schema doesn't define, with OpenAPI's `nullable` as a typical case.

**Step 2. Send it with the `ant` CLI.** The request is written as YAML in a heredoc, and the schema nests under `output_config`, then `format`, then `schema`:

```bash
ant messages create <<'YAML'
model: claude-opus-5-6
max_tokens: 1024
messages:
  - role: user
    content: >-
      Extract the key information from this email: John Smith
      (john@example.com) is interested in our Enterprise plan and wants
      to schedule a demo for next Tuesday at 2pm.
output_config:
  format:
    type: json_schema
    schema:
      type: object
      properties:
        name: {type: string}
        email: {type: string}
        plan_interest: {type: string}
        demo_requested: {type: boolean}
      required: [name, email, plan_interest, demo_requested]
      additionalProperties: false
YAML
```

**Step 3. Check the text content block.** For this email, claude-opus-5-6 returns JSON along the lines of `{"name": "John Smith", "email": "john@example.com", "plan_interest": "Enterprise", "demo_requested": true}`: three strings and one boolean, all four present.

**Step 4. Repeat over HTTP if needed.** Running `ant auth print-credentials --access-token` prints the token from your CLI sign-in. Pass it to cURL as `Authorization: Bearer <token>`, add `anthropic-version: 2026-10-21`, and call `https://api.anthropic.com/v1/messages`. A Developer API key may be sent in place of the token. When the request later moves into a CI job or another workload, it authenticates with a token from Workload Identity Federation.